A regular `ant auth login` issues a token that is scoped to one workspace, which limits Claude's `ant` CLI to the resources in that workspace. You pick the workspace in the browser the first time you sign in under a profile, the name that a sign-in is stored under. Members of several Claude Console organizations choose the organization before the workspace. Passing `--workspace-id` selects the workspace directly, and the workspace picker is skipped.

```bash
ant auth login --workspace-id wrkspc_01...
```